**Whose name should I look under for Voyage AI models on AWS Marketplace? I assumed Anthropic's, since we're pairing them with Claude.**

Look under MongoDB. Voyage AI models are available on AWS Marketplace through [MongoDB's seller profile](https://aws.amazon.com/marketplace/seller-profile?id=c9032c7b-70dd-459f-834f-c1e23cf3d092). The provider is Voyage AI by MongoDB, and Anthropic doesn't offer an embedding model of its own.

For deployment steps, MongoDB publishes [Deploy Voyage AI models using AWS Marketplace](https://www.mongodb.com/docs/voyageai/management/aws-marketplace/). The marketplace is an additional way to get the models. The other route is to create a model API key in MongoDB Atlas and request embeddings through the `voyageai` Python package, the official TypeScript client, or HTTP calls to the Atlas Embedding and Reranking API.